An engineer building a log collector for a video game studio downloads the whole activity feed from Claude Platform, then throws most of it away in a script. He only cares about changes to security control attestations, which are people's recorded statements about recommended settings or practices.

The Compliance API Activity Feed can do that filtering. Setting `activity_types[]` to `org_security_control_attestation_updated` returns Security posture activities alone. `created_at.gte` gives the earliest `created_at` to include, and `order=asc` puts the oldest activities at the front. With cURL and a Compliance Access Key:

```bash
curl --fail-with-body -sS -G \
  "https://api.anthropic.com/v1/compliance/activities" \
  -H "x-api-key: $ANTHROPIC_COMPLIANCE_ACCESS_KEY" \
  -H "anthropic-version: 2026-10-21" \
  --data-urlencode "activity_types[]=org_security_control_attestation_updated" \
  --data-urlencode "created_at.gte=2026-10-20T00:00:00Z" \
  --data-urlencode "order=asc" \
  --data-urlencode "limit=5000"
```

The key needs the `read:compliance_activities` or `read:org_audit` scope and must cover his organization.